**Q: OK, I've got a throwaway workspace for each task my Claude agent runs. Once it finishes, what do I actually assert on?**

Inspect the end state, meaning whatever the agent left in that workspace, and do it programmatically. A solid set of checks:

1. The tests pass.
2. The diff applies cleanly.
3. The files, rows or values you expected are present.
4. Nothing off-limits was touched.
5. The step count and tool-call count stayed within budget.

The first three confirm that the job got done, and the last two confirm that the agent stayed within its limits while doing it. Qualities these checks cannot see, such as readability, are the place to add a rubric or pairwise judge.